Space, power, and cooling are the three things a customer provides when it hosts an AWS-operated Claude deployment in its own data center. AWS, for its part, applies the security and operational standards it uses for any AWS Region to that on-premises deployment. Anthropic described this arrangement when it announced Claude via AWS AI Factories.